**Grounding with retrieval** is one of Anthropic's prompting techniques for consistent Claude output, and it works on what a response says. Claude is given a fixed information set, meaning a defined body of reference material, and its responses are grounded in that material. The technique suits tasks that require consistent context, with chatbots and knowledge bases as the named examples. Anthropic illustrates it with an IT support prompt whose fixed set is two knowledge base entries, one on resetting an Active Directory password and one on connecting to a VPN.